A learner who wants the lessons on MCP or Skills in Claude Platform 101, a course on Claude Academy, will find them side by side. "Skills" comes first and "MCP" directly after it, with "Built-in tools" ahead of the pair and "Context management" behind it. The heading that covers these four lessons is "Extending your agent".